Marta maintains an aging inventory system and asks Claude whether it is worth porting to a new language. Nothing has been prepared in the repository yet. Claude's report comes back favorable, and she is surprised that no further work starts.

That pause is what the `code-migration` skill in Anthropic's Claude Code Migration Kit prescribes. When no migration artifacts exist, meaning the `migration/` directory is absent, the skill tells Claude to run `prompts/00-feasibility.md`, produce the report, deliver the verdict and stop.

Claude is told not to begin Step 1, which creates the map and the rules, in the same session, even if the verdict is "migrate now". The skill's stated reason is that the human kicks off each phase. Marta therefore reads the report, signs off on feasibility if she agrees, and starts the next phase herself.